**Does Anthropic seek out personal data for training?**

Much of what is published on the Internet concerns people, so a training set drawn partly from public web content can contain details about individuals. Anthropic acknowledges this possibility for the data behind Claude and makes no claim that the training set is free of personal data. Its position is about intent: using personal data for training is not something it actively sets out to do. Anthropic's wording is that its training data may "incidentally" include personal data.